**Finding the token when a relay filters events**

The relay server behind a business-plan builder forwards only text fragments from Claude's stream to the browser and throws away the other events. When a long plan stops early, the backend has nothing to continue with.

The relay is discarding the event that matters. With Resumable Messages, a Claude Platform beta (header `resumption-2026-10-08`), the resumption token of a paused stream arrives in `message_delta`. A stream that paused inside a block at `max_tokens` closes like this:

```sse
event: content_block_stop
data: {"type": "content_block_stop", "index": 1, "incomplete": true}

event: message_delta
data: {"type": "message_delta", "delta": {"stop_reason": "max_tokens", "stop_sequence": null, "stop_details": {"type": "max_tokens", "resumption": {"type": "available", "token": "Er0BCkYIBxgC..."}}}, "usage": {"output_tokens": 32768}}

event: message_stop
data: {"type": "message_stop"}
```

The relay should parse `message_delta`, read `delta.stop_details.resumption`, confirm that its type is `available`, and keep the token.